`references/math.md` is a reference file of the `k12-lesson-differentiation` skill in Anthropic's GitHub repository `anthropics/k12-teacher-skills`, at the path `plugin/skills/k12-lesson-differentiation/references/math.md`. Titled "Math — differentiation pedagogy", it is loaded when the subject of the lesson is math. It contains eight differentiation rules and instructs Claude to apply all eight of them to every differentiated lesson. The skill itself adapts an existing lesson into tiered versions for students below, at and above proficiency level.